**What is the code-map.md file in Anthropic's Playground plugin actually for?**

It is one of the templates used by the playground skill, which ships in the Playground plugin of Anthropic's claude-plugins-official GitHub repository. A playground is a self-contained HTML file with interactive controls, a live preview and a prompt output that the user copies back into Claude. The code map template covers playgrounds whose subject is codebase architecture: how components relate to each other, how data flows, how the system splits into layers, and the overall system architecture. It also adds interactive commenting, so the person exploring the diagram can leave feedback on what they see. The file lives at `plugins/playground/skills/playground/templates/code-map.md`.